"Substantial impairment of the value of the installment" is the test that takes the place of the perfect-tender rule when goods are sold under an installment contract, and breach in the aggregate calls for "substantial impairment of the value of the whole contract." Both standards belong to U.C.C. (Uniform Commercial Code) § 2-612, whose analysis differs materially from common-law breach or the single-delivery framework of § 2-711. That is how the `claim-chart` skill, part of the litigation-legal plugin in Anthropic's claude-for-legal repository, describes installment contracts for its civil element charts.